A memo that says only "escalate to legal" fails one of the checks that come before delivery of an IP clause review. What passes is an approver identified according to the practice profile, the CLAUDE.md file that the cold-start interview writes for the user's practice. The requirement to name the approver belongs to the ip-clause-review skill, found in the ip-legal plugin of Anthropic's claude-for-legal repository.